**Briefing: The Reach and Ambition of Datadog's Temper**

**Subject.** Temper is the kernel Datadog built so that agents produce specifications, which it verifies and deploys, in place of application code. Anthropic profiled it in an article dated July 21, 2026.

**Core idea.** Every artifact should be small enough to fit in someone's head. The Datadog team offers this as a test for agent output in general: if a human cannot hold a generated piece in mind and reason about it, the team is back where it started.

**Precedent.** The article notes that this way of building is decades old in high-assurance software, with aviation and financial systems as examples. General software went without it because the cost of achieving such rigor with humans was too high until agents entered the picture.

**Scope.** Sesh Nalla, Datadog's VP of engineering, called it a surprise that Temper began to feel more general than agent infrastructure. His explanation is that much software amounts to control logic around database APIs. He lists four elements of that shape:

- state
- policies around mutation
- lifecycle transitions
- integrations with external systems

Nalla said Temper could be universal in the sense that it can be applied to any software shaped like this.

**Outlook.** A dark factory is a software process where agents keep working with no humans on the virtual factory floor. Nalla suggested that it might not be the stopping point, provided agents can build software autonomously inside factories with this kind of discipline. Software made that way, he said, "starts to feel like an organism we can grow, cultivate, and evolve through feedback, selection, and adaptation."